Anthropic's article "Turning conversation into knowledge: how Slack builds human-agent teams" gives three practices for treating conversation history as a knowledge base. Default to public channels, because agents can only learn from what they can see, and decisions made in direct messages (DMs) or private threads are invisible to them and stay lost to the organization. Ask agents to reconstruct why something was decided and how the context has shifted since, not just what was decided. Connect more context, such as meetings, emails, calendars and document repositories, so the team repeats itself less.